**Q: Can I get edited code into a running computer-use-demo container without rebuilding the image?**

You can, with a timing condition. The `verify` skill for the computer-use-demo in Anthropic's claude-quickstarts repository copies sources over the copy baked into the image, in its container named `cu-verify`:

```sh
docker cp computer_use_demo/. cu-verify:/home/computeruse/computer_use_demo/
```

Run the copy before the first browser session compiles the Streamlit script. Once a session has run, Streamlit's file watcher does not notice files replaced by `docker cp`. At that point the skill's advice is to recreate the container rather than use `docker restart`, which fails on a stale X lock.